`is_active: false` marks a deactivated Compliance Access Key in the `api_keys` array of the effective organization settings response (Anthropic's Compliance API). Such keys are kept in the array so that you can review which keys previously had access. Keys whose only scope is the retired `read:compliance_org_settings` also remain, for audit and cleanup visibility, although that scope no longer grants access. Appearing in `api_keys` is therefore not proof that a key works.